How can Claude tell that a discovered document is a company's official brand guidance? Several signals point that way: other files call it "the brand guide", it carries a version number or approval date, it is stored in an official "Brand" folder or Confluence space, marketing leadership or the C-suite wrote or approved it, or it is a published brand book or style guide. "Acme Corp Brand Guidelines v3.2.pdf" is one listed example. In the discover-brand source ranking of the Brand Voice plugin from Tribe AI, such documents receive the top trust weight, 1.0, under the label AUTHORITATIVE.